**What does "degrees of freedom" mean for Agent Skills?**

*The phrase came up in a design review and I nodded along. What are the options, and what decides between them?*

It refers to how specific a Skill's instructions to Claude are. There are three levels:

| Degree of freedom | Form of the instructions |
|---|---|
| High | Text-based instructions |
| Medium | Pseudocode or scripts with parameters |
| Low | Specific scripts with few or no parameters |

Two properties of the task decide the level: its fragility and its variability. Match the specificity to those. A fragile, error-prone operation calls for low freedom, a task with a preferred pattern and some acceptable variation calls for medium, and a task with several valid approaches that depend on context calls for high.